**Q: When is `keep-coding-instructions: true` the right call in a Claude Code output style, and when should I skip it?**

Ask whether the agent still does software engineering work. If it does, set `keep-coding-instructions: true` in the style's frontmatter, so that the `claude_code` preset's software engineering instructions stay in place beneath yours. A code-review persona is a good case, since reviewing code benefits from Claude Code's security and code-quality guidance.

If the output style replaces the role entirely, leave the coding instructions out, which is what a custom style does by default.

The setting works only with Claude Code's full system prompt. On the shorter prompt it has no effect; set `CLAUDE_CODE_SIMPLE_SYSTEM_PROMPT` to `0` to select the full prompt on any model.